**Asking for brevity in a long system prompt**

When a system prompt is long and a developer wants Claude Opus 5 to answer briefly, the request for brevity should appear twice. One part is the conciseness instruction itself, which tells the model to keep responses focused and caveats short. The other part is a short reminder placed near the end of the prompt. One way to write that reminder wraps a single sentence in `<tone_preference>` tags:

```text
<tone_preference>
Keep outputs reasonably concise.
</tone_preference>
```